**Close the leak, then replace the key**

Order matters when a worker that you run for self-hosted Claude Managed Agents has exposed a secret: remove the exposure before issuing a replacement. Agents can read a server API key held in the worker's environment variables, so strip it out, then replace the server API key along with your environment keys. Sandbox code could also read the environment key through the sandboxing script. In that case, redo the `srt` script and policy setup using the new archive's documentation before you replace the environment key.